Steering execution, signing the verification and applying the security patch are each assigned to people in the review roles suggested by the README of Anthropic's Code Modernization plugin for Claude Code. A security engineer receives the patch along with `SECURITY_FINDINGS.md` and applies it. Two people, the approver and a second engineer, sign `VERIFICATION.md`. The approver also directs how execution goes by making edits to `MODERNIZATION_BRIEF.md`.